Marcus maintains the plugin policy for a robotics team using Claude Code. After he adds a sixth plugin, a warning shows up, and he wonders whether the other five are still enforced.

His policy uses `enabledPlugins` in Claude Code's managed settings, which an organization deploys to all developers' machines. The value is a map of plugin IDs. In Claude Code v2.1.282 or later, an invalid entry is dropped with a warning while the other entries stay enforced, so his five valid entries remain in force.

The whole value is dropped, again with a warning, in two cases: when it isn't a map of plugin IDs, or when every entry in it is invalid.

To see which entry was dropped, Marcus can read the startup dialog in an interactive session, the stderr summary from a `-p` run, or the output of `claude doctor`.